# Worked Example: Checking a Table Value After doc-extract

Suppose a contract PDF contains a table with an in-tier column and an out-of-tier column, and the question is about the out-of-tier value. The document is converted with doc-extract, the text-extraction skill in Anthropic's Claude for Healthcare plugin:

```bash
bun <this skill dir>/scripts/extract.ts <input-file>
```

The command prints JSON containing `text`, `method` and `pages` to stdout. Had it failed, `{"error": "..."}` would have appeared on stderr with exit code 1. Since PDF is a paged format, the `text` field is page-anchored: markers of the form `=== [page N] ===` separate the pages, and the `pages` field appears because those markers exist.

The relevant table turns up on page 37. Here the skill's table caveat applies. Tables with several value columns, such as option A versus option B or in-tier versus out-of-tier, can come out interleaved line by line. Fragments of adjacent cells alternate, and text from one cell can even land mid-sentence inside the neighboring column. The values usually survive, but it can become unclear which column a value belongs to.

The next question is whether the document restates the out-of-tier value anywhere else. In this example it does not, so the skill's instruction is to verify the value against the original page before treating it as ground truth. The page number from the `=== [page N] ===` anchor goes into the Read tool's `pages` parameter, here `pages: "37"`, which renders only that page to vision rather than the whole document.